**Will updating one injection field reset the other?**

*I have a Managed Agents vault credential that substitutes the secret in both headers and bodies. I want to turn off bodies, and I'm worried that sending only that field will also switch off headers.*

Headers will stay as they are. For an `environment_variable` credential in Claude Managed Agents (beta), an update merges the `injection_location` fields one at a time. Updating with this value disables body substitution and does not touch `header`:

```json
{"injection_location": {"body": false}}
```

Creation follows a different rule, which may be behind the worry: there, a field missing from a supplied object defaults to `false`. On update, a missing field keeps its current value. Your credential ends up header-only, and the response shows both resolved fields.